**Q: Which sample prompts should I include when documenting a new agent-sdk-workshop agent?**

The README template in the anthropics/agent-sdk-workshop repository asks for four kinds, listed under "Good test prompts" in the "What to tinker with" section:

```markdown
- "The default task"
- "A variation that tests a different path"
- "Something that should be easy"
- "Something that should be hard"
```

Those quoted lines are placeholders, so swap each one for a real prompt written for your agent. Begin with the agent's default task. Next, give a variation that sends it down a different path. The last two cover both ends of difficulty: one request the agent should handle easily and one that should be hard for it.